`MEDIA_PAYLOAD_TYPE` is the Zoom RTMS enum of payload types, or codecs, and four of its values are for audio. The RTMS data types reference in the Zoom plugin for Claude (anthropics/knowledge-work-plugins) describes `L16` as uncompressed PCM audio and marks the other three as compressed:

```
1  L16    PCM uncompressed
2  G711   compressed
3  G722   compressed
4  OPUS   compressed
```